The numbers on an operations report at a software vendor do not add up. The build pipeline fetched many plugin archives last week, but the report, which counts events from the Compliance API Activity Feed, shows only a few. The feed was the wrong thing to count, because it is not a complete list of downloads.

Two gaps explain the mismatch for a Claude Enterprise organization using the Plugins API. First, the feed does not record downloads of an organization-owned plugin's archive at all. Second, although it can log a member-owned plugin's download as a `claude_plugin_archive_accessed` event, `GET /v1/organizations/plugins/{plugin_id}/versions/{version}/content` returns the files even if the feed records nothing. A report that needs the pipeline's full download count should take it from the pipeline's own log of requests.